**Q: Is `'stream' => true` really needed on the Guzzle client? I'm already calling `createStream()`, so it looks redundant and I'd like to trim it.**

Leave it in. When you supply your own Guzzle client as `'streamingTransporter'` in the Claude API PHP SDK, omitting `'stream' => true` has two effects. Your code receives nothing until the full response has arrived, and the timeout changes scope: it limits the whole stream, where normally it limits only the wait for the response to start. With a 5-second value, the entire reply would have to finish inside those 5 seconds.

The complete option for the call's `requestOptions:` is:

```php
use GuzzleHttp\Client as GuzzleClient;

$requestOptions = [
    'streamingTransporter' => new GuzzleClient(['timeout' => 5.0, 'stream' => true]),
];
```